**Q: I read every diff Claude Code produces and run the tests. Isn't that enough checking?**

It is real verification, but it has a limit. Anthropic's AI fluency research calls this observational verification: when Claude edits a file or produces a report, you review the diff, run the test or skim the output. Observation only catches errors you can see. It misses wrong assumptions, missing context and plausible-but-false claims. A diff that compiles can still encode the wrong approach, and a report that reads cleanly can still cite the wrong source. Keep reviewing and testing, and add a questioning step. For Claude Code, Anthropic's curriculum suggests asking Claude what it assumed before you accept the diff.